How do the agents know which codebase "this repository" means? In Claude's Python orchestration mode example, they work wherever the script was started. A developer who wants a project reviewed opens a shell at the project's root and runs `python orchestration_mode.py "<task>"` there, putting the request in place of `<task>`. Since model-written bash commands then execute unsandboxed on that machine, the developer should be comfortable exposing both the folder and the environment. The launch directory is the setting that matters here.